**Q: We offer Enterprise Frontier Safeguards to our customers, and their traffic runs through our Anthropic organization. I'd heard that attaching a key can enable Access Transparency org-wide. Does that apply to us?**

It doesn't. For the organization that carries your customers' traffic, attaching a customer-managed encryption key (CMEK) leaves the organization as a whole without Access Transparency, the record of Anthropic personnel viewing covered content. It turns on workspace by workspace instead.

The scope is decided by the first case that fits, and offering Enterprise Frontier Safeguards to customers is first. It therefore takes precedence over the case for Claude Platform, Claude Platform on AWS and Claude Models on Google Cloud (Anthropic managed). It also precedes the Claude Enterprise case, which is the organization-wide one that you heard about.